Inside an alert-enrichment service, a home-made classifier guesses whether each alert is hard or easy and then decides whether to switch reasoning on and how many tokens to allow for it. The team, now verified for Claude Mythos 5.2, wonders how to port that logic.

Most of it has no counterpart on this model. Claude Mythos 5.2 uses adaptive thinking, in which the model itself determines how much to think, and that thinking is always on. The developer's lever is the effort parameter, which steers the amount of thinking. On the Claude API, effort defaults to `high` for Claude Mythos 5.2, so a request that leaves it out runs at that level. Setting a token allowance by hand with `budget_tokens` is extended thinking, the manual mode found on earlier models.